**Q: I'm new to trial statistics. What am I supposed to write under "General Approach" in the clinical-trial-protocol skill's template about summaries and significance?**

Section 9.4.1, General Approach, of `FDA-Clinical-Protocol-Template.md` in Anthropic's anthropics/healthcare repository lists points to address as a guide and as appropriate. For descriptive statistics, describe how categorical and continuous data will be presented. The template's examples are percentages, means with standard deviations, median and range. For inferential tests, indicate the p-value and confidence intervals for statistical significance (Type I error), and say whether the tests are one-tailed or two-tailed.